A library catalog system has two Java services, one on Java 17 and one still on Java 8. Both call Claude today, and one of them will soon manage its own connection to a Model Context Protocol (MCP) server that exposes catalog records. The architect has to pick which.

The Java 17 service is the candidate. The Anthropic SDK's client-side MCP helpers, which convert MCP types into Claude API types, are published in a separate artifact, `com.anthropic:anthropic-java-mcp`, and it requires Java 17 or later. The base `com.anthropic:anthropic-java` SDK supports Java 8, but that doesn't extend to the helpers. The artifact is added next to the base dependency, in Maven or, as here, in Gradle:

```kotlin
implementation("com.anthropic:anthropic-java:3.27.0")
implementation("com.anthropic:anthropic-java-mcp:3.27.0")
```